One `get_weather` client tool plus a short question comes to 403 input tokens on `claude-opus-5-6`. To measure a Claude API request like this in Python before sending it, describe each tool by `name`, `description` and `input_schema`, and hand the list to the SDK's token counting method, `messages.count_tokens`, as `tools`:

```python
client = anthropic.Anthropic()

weather_tool = {
    "name": "get_weather",
    "description": "Get the current weather in a given location",
    "input_schema": {
        "type": "object",
        "properties": {
            "location": {
                "type": "string",
                "description": "The city and state, e.g. San Francisco, CA",
            }
        },
        "required": ["location"],
    },
}

response = client.messages.count_tokens(
    model="claude-opus-5-6",
    tools=[weather_tool],
    messages=[{"role": "user", "content": "What's the weather like in San Francisco?"}],
)

print(response.json())
```

```json
{ "input_tokens": 403 }
```